Reading through a solar-panel quoting agent, a developer spots four functions that might alter earlier turns, rewrites all four in one commit, and declares the lost-reasoning problem on Claude Fable 5.1 solved. A reviewer asks for proof.

The `/claude-api preserved-thinking-migration` workflow supplies it differently. Preserved thinking is the check, present on Claude Fable 5.1, that a replayed `thinking` block's `signature` matches the conversation sent before it. The workflow finds which edits this harness makes and proves each one with the Claude API's own response. It fixes the edits one at a time, then proves each fix the same way.

Here that means splitting the commit. Its `drop_block_probe.py` script replays a captured conversation and records what the API dropped and why, per turn and per conversation, so each function gets a before-and-after result.